**Naming who a request is for**

A platform that makes requests on behalf of many end customers may want each request to state which customer it serves. The first step is to register those end customers, so that a request has a registered customer to name. Anthropic documents this capability on platform.claude.com, in the beta part of its API reference, as the User Profiles API, and each registered end customer is represented there by a user profile.